**Q: I assumed the prior-auth-review-skill produces the same boilerplate for every outcome and just changes the word at the top. True?**

No, the content depends on the decision. In Subskill 2 (Decision & Notification) of this skill from Anthropic's anthropics/healthcare repository, each prior authorization outcome gets its own elements. An approval includes an authorization number, validity dates and limitations. A denial gives specific reasons, policy references and appeal rights. A pend, the outcome that asks for more documentation rather than approving or denying, includes the documentation requests and a submission deadline. After generating that content, Claude creates the provider notification letter and documents the audit trail.